Configuring only `autoMode.environment` in Claude Code doesn't disturb the auto mode classifier's default `allow`, `soft_deny`, or `hard_deny` rules, because the four sections are evaluated separately. The risk lies in a list you do set, where built-in rules can be lost unless you carry them along. This example adds an exception and preserves the built-in ones:

```json
{
  "autoMode": {
    "allow": [
      "$defaults",
      "Writing to s3://acme-scratch/ is allowed: ephemeral bucket with a 7-day lifecycle policy"
    ]
  }
}
```

The entry doing the preserving is the literal string `"$defaults"`, and every list you set should contain it.